**supplier-quote-request and who sends the emails**

The supplier-quote-request skill in the Claude for Manufacturing plugin drafts supplier emails and leaves the sending to the buyer. If someone says "send them out," the skill's instruction is to return the drafts along with a sentence stating that nothing was sent. A yes from the buyer extends only to the drafts displayed and the suppliers displayed. A send is logged only after the buyer reports having sent it, using the date the buyer gives, and the earliest such send becomes `rfq_issued_at`.